`MaxRetries` is the C# spelling of the client option that controls automatic retries in the Claude SDKs. The default is two retries, for three attempts in all, and `0` turns retries off. The option is named `max_retries` in general, with these variations:

| Language | Option |
| --- | --- |
| TypeScript, PHP | `maxRetries` |
| Java | `.maxRetries()` |
| C# | `MaxRetries` |
| Go | `option.WithMaxRetries()` |
| Rust | `.max_retries()` |